**Timeline: the arrival of Anthropic's Citations feature**

**Before the feature existed.** By Anthropic's account, a developer who wanted Claude to show where its statements came from had to write complex prompts instructing it to include source information. Anthropic says this often produced inconsistent performance and took significant time in prompt engineering and testing. The underlying need was a specific one for AI applications: verifying the sources behind AI-generated responses.

**June 23, 2025.** This is the date on Anthropic's article "Introducing Citations on the Anthropic API." It presented Citations as a new API feature through which Claude can ground its answers in source documents. Claude could now give detailed references to the exact sentences and passages behind a response, which Anthropic said leads to more verifiable, trustworthy outputs. Two platforms were listed as having the feature generally available: the Anthropic API and Google Cloud's Vertex AI. The article also named two supported models, the new Claude 3.5 Sonnet and Claude 3.5 Haiku.

**June 30, 2025.** An update added to the same article reported that Citations was now available in Amazon Bedrock as well.

Taken together, the two dates are one week apart, and they bring the number of platforms named for Citations to three: the Anthropic API, Vertex AI and Amazon Bedrock. The Bedrock update concerned platform availability only and named no models.